If the description of a user flow is kept in Drive, and the project doc should end up containing a link to the finished clickable prototype, Claude Cowork can handle both the reading and the write-back. The piece that enables this is the Google Drive connector, added from Customize → Connectors. Prototyping in Cowork does not depend on it, so a team can leave it unconnected and put the flow description in the working folder.